Kwame writes scheduling software for a dental group whose Claude Enterprise organization has the HIPAA configuration applied. The morning after the change, Claude still responded inside his editor, and he took that as proof that the editor was covered by the group's agreement with Anthropic.

That conclusion is wrong. The Claude Code extensions for VS Code and JetBrains keep working with the HIPAA configuration applied, but they aren't part of (local mode), and the organization's Business Associate Agreement (BAA) doesn't cover them. "(local mode)" refers to local sessions in Claude Code in the terminal, Claude Code in the Code tab of Claude Desktop, or Cowork in Claude Desktop.

For a Claude Code (local mode) session, Kwame can use the terminal or the Code tab. To check any other service, he can consult Anthropic's HIPAA-ready offering Implementation Guide, which has the full list of Eligible Services.